A team might expect that agreeing to a beta's terms touches only the one workspace it plans to use. On Claude Platform on AWS, one agreement reaches wider than that. Activity recording begins through the Compliance API, Anthropic becomes able to copy data into your storage, and the record of Anthropic personnel access called Access Transparency is permanent wherever it turns on. These are the three main side effects to review ahead of accepting the Enterprise Frontier Safeguards (EFS) terms.